Debugging a Claude API response in Java sometimes comes down to one question: was a property left out, or was it sent as null? The Anthropic Java SDK answers it at the level of the raw JSON. Putting an underscore in front of the property's method name, as in `_id()`, returns a `com.anthropic.core.JsonField`. Absence from the response shows up as `isMissing()`, and a literal null shows up as `isNull()`.

```java
JsonField<String> id = client.messages().create(params)._id();

if (id.isMissing()) {
    IO.println("id is absent from the JSON");
} else if (id.isNull()) {
    IO.println("id was set to null");
}
```